Ratings, key topics, and an explanation of why a course suits the learner's specific situation all accompany the concrete next step that one Claude marketplace plugin recommends. To arrive at that recommendation, the plugin goes through course curricula and checks fit against the learner's role. The step that does this is called Path Finder, and it is the last of the three steps in Learn with Coursera.